**Making the classifier review commands my allow rules would approve**

*How do I stop my shell allow rules from short-circuiting the check in Claude Code's auto mode? Any downside?*

Set `autoMode.classifyAllShell` to `true` in your Claude Code settings:

```json
{
  "autoMode": {
    "classifyAllShell": true
  }
}
```

This suspends your Bash and PowerShell allow rules in two situations: while auto mode is active, and in plan mode while the classifier reviews commands. The classifier is the component that judges tool calls in place of routine permission prompts. Without the setting, narrow rules such as `Bash(npm test)` are normally resolved before it runs.

The downside is speed. In auto mode and plan mode, any command that only an allow rule would have approved takes longer, because each one waits for a classifier decision.